Guitarists using a tablature editor trade exact fret numbers with Claude, bar by bar. When the session gets long, the chat about earlier songs can be condensed, but a paraphrase of the riff being edited right now would be useless.

Compaction in the Claude API replaces older turns with a summary that Claude writes on the server, and both beta kinds can leave the latest turns word for word.

With compaction on demand, the application keeps the recent turns, and the summary covers only the older ones. It requests the summary with the `compact-2026-09-04` header and the top-level `compaction` parameter, then places the returned block first in `messages`, replacing just the summarized messages.

With compaction at a token threshold, the application pauses after compaction and reinserts the turns. On models with preserved thinking, those reinserted turns do not keep their thinking.